Once a seller has approved an action on a set of Common Room contacts, Claude is told to start the run and report two things: the runId, which identifies that run, and any contacts that were rejected up front. A second run may not be chained on without asking the seller first. The run is started by calling `commonroom_enroll_in_sequence` or `commonroom_push_contacts`, as directed by contact-actions, a skill in the partner-built Common Room plugin in Anthropic's knowledge-work-plugins repository.